An online language school already has a Google Cloud project for its lesson videos. A developer plans an afternoon to add essay feedback with Claude and assumes that installing a library is the only step, since the project and its Google credentials exist.

Claude Models on Google Cloud (Anthropic managed), the Anthropic-operated Claude API reached through a Google Cloud project, has first-time setup beyond the library. It consists of three things: a Marketplace subscription, two services to enable, and an Anthropic organization. Billing for the platform runs through Google Cloud Marketplace.

An existing project alone doesn't complete this setup, so the school's plan should list all three items. Installing the SDK client is a separate task. In Python that client is `AnthropicGoogleCloud`, installed with `pip install -U "anthropic[google_cloud]"`, and it is in beta.